A retired ferry captain wants a wall piece about his years on the water. Hearing that Claude starts from a general statement of style that never mentions boats, he asks where his own subject comes in.

The canvas-design skill in Anthropic's anthropics/skills repository divides the work between two ingredients. One is the design philosophy, the written aesthetic worldview that Claude creates first, and it provides the aesthetic language. The other is the topic that Claude deduces from the user's request. The skill says this topic "provides the soul - the quiet conceptual DNA woven invisibly into form, color, and composition."

So the captain's subject enters through the deduced topic. It shapes the forms, colors and arrangement on the canvas, while the philosophy stays generic and determines the look in which that subject is expressed.